**Keeping coordinate spaces straight across multiple images**

Each image in a conversation has its own pixel space, so a zoom rectangle only makes sense for the image it was chosen on. Claude needs two pieces of information per image to request a crop correctly: a number to refer to it by, and its width and height. The Claude Cookbook zoom-tool recipe supplies both through a text block that precedes every image, and the number matches the tool's `image_index` argument. The Python format string for this label is:

```python
f"Image {i} ({view.width}x{view.height} pixels):"
```